**Q: What do I see if `ncr-writeup` in Claude for Manufacturing can't update the Quality Register during a run?**

The skill falls back to showing the Quality page in the conversation, with its placement line and the message "The Quality Register was not updated: [reason]."

That fallback page has limits. It could not read the register's other rows, so it shows only the nonconformance report (NCR) from the current run and says so. It never prints an open count that it could not compute. The register row for the current NCR, keyed `<site>_<ncr_ref>`, still appears in the reply's summary table, where it is marked not stored.